**Q: We run a gateway in front of an MCP server, and some responses come back scoped as private. Does that mean no caching whatsoever?**

Caching is still allowed, within a boundary. A `cacheScope` of `"private"`, as defined in version 2026-07-28 of the Model Context Protocol (MCP) specification, means the response holds private data that isn't meant to be shared between callers. Cached responses MAY be reused for the same authorization context, but caches MUST NOT be shared across authorization contexts. A different access token, for example, requires a different cache.

Servers would choose `"private"` for `resources/read` results that depend on the authenticated user, and for filtered list results that vary per user.